Mei-Ling is an IT administrator at an architecture firm. A designer has moved to another department, and her Rust script must check his entry in the old team's Anthropic workspace, then either alter it or take him out.

The Anthropic Rust SDK covers this with the beta resource `client.beta().organization().workspaces().members()`. Three of its methods act on one member, and all use the path `/v1/organizations/workspaces/{workspace_id}/members/{user_id}`:

| Method | HTTP verb | Awaited result |
| --- | --- | --- |
| `retrieve(MemberRetrieveParams)` | `GET` | `BetaWorkspaceMember` |
| `update(MemberUpdateParams)` | `POST` | `BetaWorkspaceMember` |
| `remove(MemberRemoveParams)` | `DELETE` | `MemberRemoveResponse` |

She looks him up with `retrieve`, changes the membership with `update`, or ends it with `remove`. Her script has to handle a different type for removal, since `remove` returns `MemberRemoveResponse` and not a member object. The method is called `remove` even though its verb is `DELETE`.